**Connection and TLS errors in risk detection email: a textbook overview**

Risk detection on a self-hosted Claude Managed Agents server sends email when a daily check finds new high-risk agent sessions. Those emails go through a mail server that the operator names in the `mail` settings. Five of the possible mail errors concern how the two servers reach and trust each other.

*Reachability.* Messages that contain `i/o timeout`, `connection refused`, or `lookup` point to the address. The operator checks `mail.host` and `mail.port`, and confirms that the Managed Agents server can reach them directly.

*Encryption.* Two messages concern how TLS begins. The message `mail.port: 465 is a port for TLS from the first byte` rejects port `465`, and the remedy is port `587`. The message `the server does not offer the upgrade` calls for a mail server or port that offers STARTTLS.

*Certificates.* Two similar messages have different remedies. With `the certificate is signed by an authority this host does not trust`, the issuer is at fault: the mail server needs a certificate from an authority that the Managed Agents server trusts, or the Managed Agents server must be set up to trust the organization's own certificate authority. With `the certificate is not valid for the configured host`, the name is at fault, so `mail.host` must be set to a name that the certificate carries.

Each quoted string is text that a longer message contains. These messages appear in the server log, and the `check-mail` command shows the mail errors too. After any fix, the operator restarts the server.